Given the Okta domain `acme.okta.com` and a custom authorization server with ID `aus1a2b3c4d5e6f7g8h9`, the server's URL follows the pattern `https://<your-domain>.okta.com/oauth2/<auth-server-id>`. Had the team used Okta's built-in default server, the path would be `/oauth2/default` instead. To register the server with Anthropic for Claude API Workload Identity Federation, the team creates a federation issuer and places that URL in `issuer_url`:

```json
{"name": "okta-prod", "issuer_url": "https://acme.okta.com/oauth2/aus1a2b3c4d5e6f7g8h9", "jwks": {"type": "discovery"}}
```